**The `ignoring CLAUDE_CODE_AUTO_MODE_MODEL` log entry**

`ignoring CLAUDE_CODE_AUTO_MODE_MODEL` is the text to search for in a Claude Code debug log when the auto mode classifier ran on a model you didn't choose. It gives the reason and any step to take. Look for it when the `classifier_request_started` line shows a model after `model=` that differs from the one in `CLAUDE_CODE_AUTO_MODE_MODEL` (v2.1.302 or later). The log comes from starting Claude Code with `--debug-file`.